Linux devices running a Claude Desktop version older than 4.16336.0 treat any unrecognized key in their managed settings as an error. For a Claude for Government connection they should get only `"bootstrapUrl"` and `"disableDeploymentModeChooser": true`. After a device reaches 4.16336.0 or later, the administrator adds `deploymentMode`:

```json
{
  "bootstrapUrl": "https://<claude-for-government-host>/gateway-api/user/bootstrap",
  "disableDeploymentModeChooser": true,
  "deploymentMode": "3p"
}
```

These top-level keys are saved as `/etc/claude-desktop/managed-settings.json`.